Keeping users served after a history edit costs reasoning; refusing the request costs availability but exposes the fault at once. That is the trade-off on Claude API models with preserved thinking, for example Claude Mythos 5.2, when a replayed thinking block fails to match the earlier `system` prompt, `tools` or messages. A harness in which every mismatch signals a bug, with no known causes left unfixed, wants the loud failure: `prefix_mismatch_behavior: "error"`. One that needs a temporary way to degrade, discarding reasoning past the edit and continuing, uses `prefix_mismatch_behavior: "drop_block"`.